A cleanup script at a board-game retailer wipes a folder of small signed text files every month to keep things tidy. Those files were the only saved statements about Anthropic's access-event history.

They are checkpoints from Claude Platform's Access Transparency transparency log (beta, read through the Compliance API), each committing to every entry at the time it was signed. The protection against a rewritten history comes from the checkpoints the customer keeps, through two checks. A signature by a key listed in Anthropic's published key fingerprints proves that a checkpoint came from Anthropic's log. A consistency proof from the checkpoint saved last time proves that the history already observed only grew.

With the folder emptied, the second check has no starting point. The developer should move the last verified checkpoint to durable storage that the cleanup script never touches.